`budget_tokens`, `display` and `block_binding` are the three fields that can sit next to `type` in the `thinking` object of the Claude Messages API. Each one is tied to particular types:

- `budget_tokens` goes with `"enabled"` (deprecated extended thinking), where it is required.
- `display` goes with `"adaptive"` or `"enabled"`.
- `block_binding` also goes with `"adaptive"` or `"enabled"`. It is part of preserved thinking and needs the `thinking-binding-controls-2026-08-01` beta.

The types `"disabled"` and `"between_tools"` take none of the three.